**Our patch backlog keeps growing, and leadership's answer is to push the team harder. We sort everything by CVSS score. Would Anthropic's security people say that's enough?**

Michael Moore, Anthropic's Cybersecurity Lead, would not. In "Seven security projects for defenders to start now" (December 18, 2026), he argues that few organizations can reach short patch timelines by asking people to work faster, so the process has to change. He recommends giving every asset and repository an owner so that findings route automatically. Priority should follow exploitation and reachability in your own environment, using inputs like EPSS and SSVC, and not the CVSS score alone. Moore also advises agreeing on pre-approved classes of change, such as OS updates, security fixes to dependencies, and base image rebuilds, and letting them ship without slow processes like change boards.